Under async tools on the Claude Messages API, a `status: "running"` result can be followed by Claude ending its turn. This happens when Claude has something to tell the user: it says it and makes no tool call, not even to the `wait` tool. The application should treat this as normal, because the work is not over. The slow tool's result is delivered in a new `user` message once the tool finishes.